A new hire on a travel-booking assistant inherits a local agent server and a settings file with five secret-looking lines. She can't tell which key her app should send, and she is tempted to delete the user line as clutter.

That file is the `.env` of the Docker Compose stack for self-hosted Claude Managed Agents. Each line has one job:

* `CMA_PG_USER` names the database's role. The stack doesn't start without it, so it stays.
* `CMA_PG_PASSWORD` is the database password.
* `ANTHROPIC_API_KEY` is your Claude (Developer) API key, which the server uses for model calls.
* `CMA_SERVER__API_KEY` is the server API key that your applications send.
* `CMA_STORE__CREDENTIALS_ENCRYPTION_KEY` encrypts the server's stored secrets.

Her booking app sends the value of `CMA_SERVER__API_KEY` to the self-hosted server, not the Claude API key.